Oleg consults for two companies and copies a workspace ID from his notes to check where one client's telemetry goes. The reply has no entries, which puzzles him, because he knows this client has an export target set to cover every workspace.

The likely cause is the ID itself. In the Claude API's List Telemetry Destinations endpoint (`GET /v1/organizations/telemetry_destinations`), the `workspace_ids[]` filter only matches on IDs of the organization's own workspaces. Any other ID matches no destination whatsoever. That holds even for a destination whose `workspaces.type` is `all`, which otherwise covers each workspace in the organization.

If Oleg pasted the other client's `wrkspc_...` value, or mistyped it, an empty match is the expected outcome. He should resend the request with an ID that belongs to this organization, or drop `workspace_ids[]` to list its destinations without a filter.